**After our move to gVisor, some self-hosted Claude Managed Agents sessions are still on `runc`. I was going to archive them all, since archiving just tucks things away safely, right?**

Hold off until the files are out. Archiving a session deletes its `/workspace` volume, so anything that you still need has to be copied out beforehand. The leftover sessions are expected: a move from `runc`, the standard container runtime, to gVisor or Kata leaves earlier sessions running under `runc`. Archiving is how you end them. Until then, their commands still share the node's kernel, where a flaw can give an agent control of the node and every pod on it. Copy first, then archive.